**The Microsoft Dataverse connector on the claude.com marketplace has tools for tables too, not just records, right?**

That's right. The Microsoft Dataverse connector, which links AI assistants such as Claude to Microsoft Dataverse, lists eleven tools. Five of them have tables in their names: `list_tables`, `describe_table`, `create_table`, `update_table`, and `delete_table`. Three are named for records: `create_record`, `update_record`, and `delete_record`. The remaining three are `read_query`, `search`, and `fetch`. In the order the marketplace page gives them, the full set is:

```
create_record
describe_table
list_tables
read_query
update_record
create_table
update_table
delete_table
delete_record
search
fetch
```

Both tables and records therefore have a create, an update, and a delete tool in the Microsoft Dataverse connector.